A wedding planner's app gives Claude a `create_calendar_event` tool. The response shows a neat call with a title and times for a cake tasting, yet the calendar stays empty, and the developer wonders where the event went.

Nothing has run yet. For a developer-defined tool on the Claude API, the `tool_use` block in the response is a request naming the tool and its input. Executing it is the job of the developer's code, which here calls the calendar API and then reports back. In Python, with `response` from `client.messages.create` and `add_to_calendar` as the app's own function:

```python
import json

tool_use = next(block for block in response.content if block.type == "tool_use")
result = add_to_calendar(tool_use.input)
tool_result = {
    "type": "tool_result",
    "tool_use_id": tool_use.id,
    "content": json.dumps(result),
}
```

That block goes to Claude in a `user` message in the next request.